One Zoom interview produced several files, and Yusuf, a radio producer's assistant, needs to sort them: the sound goes to the audio editor, the captions go to the web team. He needs to know which label means what.

According to the Recording & Transcription guide in the partner-built Zoom plugin for Claude, in Anthropic's knowledge-work-plugins repository, recording files come in multiple formats, identified by each file's `file_type`:

- `M4A` is an audio-only recording.
- `MP4` is a video recording that includes audio.
- `TRANSCRIPT` is a JSON transcript.
- `VTT` is a WebVTT caption file.

The guide's example loops over `recording_files` and uses a `switch` on `file.file_type`, calling `saveFile` with `'audio'`, `'video'`, `'transcript'` or `'captions'` respectively. Yusuf sends the `M4A` file to the audio editor and the `VTT` file to the web team.